**I have some data and want charts fast, just to poke around and see what's going on. Should I ask Claude for a spreadsheet?**

For that goal, Claude Data is the closer fit. It is the kind of Claude artifact best for a dashboard of charts and numbers built from your data, meant for quick, exploratory questions. Claude Data is available on paid plans. A spreadsheet is a different kind of artifact: Claude Sheets (beta, paid plans) is best when you want formulas that you, your teammates and Claude edit together, as in a budget or forecast. Since you want to look at charts and numbers and explore, name Claude Data in your request or describe the dashboard you have in mind.